Transcripts from a bicycle-shop parts assistant on `claude-fable-5-2` contain only JSON for tab listings, and the support lead wants to see the words Claude reads.

When Claude calls `list_tabs` in the browser use tool (`browser_toolset_20260801`), the application returns a `browser_state` block holding the tab inventory, and the API renders it. Two tabs with the first active become:

```text
Available tabs:
  • tab_id tab-1: "Documentation" (https://example.com/docs) (current)
  • tab_id tab-2: "Pricing" (https://example.com/pricing)
```

After the `Available tabs:` heading, each tab has its own line, indented two spaces, with the `tab_id`, the title in quotes, and the URL in parentheses. The `(current)` marker is added to the active tab only. If `tabs` is empty, the whole message is `No tabs available`. The shop's code doesn't produce any of this text itself; it supplies the block alone.